HR and finance self-service are the areas described as available today for people reaching Workday through Claude. More specialized and multi-step work belongs to a wider set of agent capabilities that the connector is "built to support" over time. Both statements are claims made by the Claude marketplace listing for that connector, Sana from Workday.